**Practice exercise: what can you infer from this polling call?**

The following Python SDK fragment comes from a webhook-triggered self-hosted worker for Claude Managed Agents. It drains the environment's work queue after a `session.status_run_started` event arrives. Here `client` is an `anthropic.AsyncAnthropic` instance, and the environment ID and key come from environment variables.

```python
async for work in client.beta.environments.work.poller(
    environment_id=environment_id,
    environment_key=environment_key,
    block_ms=None,
    reclaim_older_than_ms=2000,
    drain=True,
    auto_stop=False,
):
    await client.beta.environments.work.worker(workdir="/workspace").handle_item(
        work_id=work.id,
        environment_id=environment_id,
        session_id=work.data.id,
        environment_key=environment_key,
        work_secret=work.secret,
    )
```

**Tasks**

1. Name the API behind this code, its status, and the platforms that offer it.
2. List every beta header required for this kind of worker.
3. Explain in one sentence why such a header exists.
4. State what happens to the session's transcript once `handle_item()` returns.

**Answers**

1. It is the Managed Agents API. It is in beta on the Claude API and on Claude Platform on AWS, and a developer deploying prebuilt workers on either one must send the required beta header.
2. The list has one entry, `managed-agents-2026-04-01`.
3. Beta headers give access to experimental features and new model capabilities ahead of their arrival in the standard API.
4. The transcript stays. `handle_item()` downloads skills, runs tool calls, posts results back and returns, but sessions are stateful resources, and a transcript is kept until the developer deletes it.